**Money Forward: company profile**

Money Forward is one of Japan's largest cloud-based financial software companies. Founded in 2012, it offers products spanning personal finance, accounting, payroll and invoicing, and it serves more than 17 million individual users and 400,000 businesses. Anthropic's Claude Code case study on the company describes it as evolving from digital transformation to AI transformation, with the goal of becoming Japan's leading back-office AI company.